Before a recipe-translation service goes live, its developer wants to see exactly what will be created in the account without touching anything yet. Her agent and its sandbox settings are written as files for Claude Managed Agents, Anthropic's hosted agent service, and the `ant` CLI has a preview mode for this case:

```sh
ant apply --dry-run -v agents/recipe-translator.md environments/recipe-translator.yaml
```

With `--dry-run -v`, the command prints the full plan, including every field, and changes nothing. Once the plan looks right, she drops those flags:

```sh
ant apply agents/recipe-translator.md environments/recipe-translator.yaml
```

This version asks for confirmation and then creates the agent and the environment. When she later rewrites the system prompt to handle metric units, she runs the same command again, and it updates the resources. One command therefore covers both first creation and later edits.